**Q: I assumed the extra context generated for each chunk was only for the embedding step. So the reranker just gets the raw chunk text, right?**

No. In the Claude Cookbook guide "Enhancing RAG with contextual retrieval" (September 13, 2024), the Cohere reranker receives both parts. Contextual embeddings add a chunk-specific description to each chunk before embedding, and that description is reused when reranking, the stage where Cohere's `rerank-english-v3.0` model re-scores retrieved candidates. The Python code builds each document from the original chunk, a blank line, the label `Context:` and the generated description:

```python
semantic_results = db.search(query, k=k * 10)
documents = [
    f"{res['metadata']['original_content']}\n\nContext: {res['metadata']['contextualized_content']}"
    for res in semantic_results
]
```

Here `db` is the contextual vector database. Having both `original_content` and `contextualized_content` gives the reranking model richer information for judging relevance.